A friend at a security lab sends a compiler-tooling developer a working config, and the model line in it is one she has never seen: `claude-mythos-5-2`. She wants that level of reasoning for her bug-bisecting agent and wonders whether to paste the line in.

That depends on her organization. Claude Mythos 5.2 is available only to organizations verified through Anthropic's verification programs, such as the Cyber Verification Program, and it should be used only when the organization has that access. Her company has never been through one.

She gives up nothing by skipping it. Claude Fable 5.2 is the same model, open to all customers, with the same capabilities, limits, per-token pricing and API behavior. She keeps the rest of the config and sets the model to `claude-fable-5-2`.